A recruiting platform runs Claude on Claude Models on Google Cloud (Google managed) and has accepted the Platform Zero Data Retention terms. Some client companies don't meet Anthropic's eligibility criteria, so their requests to the covered models need standard retention. The team wants somewhere to send those requests where zero data retention (ZDR) won't switch on.

A new Google Cloud project is the right home, because ZDR can cover any project linked to the company, even one linked later. The order of work matters:

1. Create the project for the requests that shouldn't get ZDR.
2. Configure it to meet the 30-day data retention requirement of the models it uses.
3. Ask the Anthropic account team to keep ZDR off that project.
4. Hold off on linking it in the Verification Portal until the account team confirms.

Linking early is risky because the platform can't undo ZDR on a project there.